**A single custom domain for a Claude connector's MCP endpoint and authorization server**

A single custom domain is an alternative way to make Claude's OAuth discovery work for a remote MCP server. The developer serves both the MCP endpoint and the authorization server behind that one domain. Two conditions apply: the developer must control both hosts, and the domain must be able to route `/.well-known/*` as well as the MCP path. Claude does not require this layout, since the authorization server may also stay on a different host from the MCP server.